Before stacking several Claude API cost levers together, a team needs a base configuration, and the Claude Cookbook's "Cost Optimization on the Claude API" (August 9, 2026) chooses the least expensive one that still passes the entire eval. Cheaper options in its saved run missed claims: low-effort Sonnet scored 9/10 and 8/10, and Haiku scored 7/10 and 4/10. Local results can differ, because agent loops do not behave identically from run to run. In that saved run, the lowest-cost setup reaching 10/10 was Sonnet at medium effort with auto caching enabled.